**Q: I changed our export folder path in the Claude for Manufacturing plant profile. Should `Profile version` go from 2 to 3 now?**

No. In the Claude for Manufacturing plugin, the config profile contract (the onboarding skill's `config-profile.md`) says that `Profile version` increments when the schema changes, not when a value changes. The field sits in the `## Plant context` block, the Markdown file that every skill reads at run time by heading match:

```markdown
## Plant context

- **Profile version:** 2
- **Configured:** 2026-09-08
- **Export folder:** Shared Documents/Plant Exports
```

A new folder path is a change to a value, so the version stays at 2. The field that a reconfigure does update is `Configured`, which holds a date.